How much has to be resent? The maintainer of a ferry-timetable notifier is writing the job that stores renewed Slack tokens, and its first draft reloads the server address, client ID, scopes and client secret from configuration on every run.

In the Anthropic Java SDK's example of rotating an MCP OAuth credential in a Claude Managed Agents vault (the beta store for MCP server logins), the update carries just three new values: the access token, its expiry and the refresh token.

```java
.auth(BetaManagedAgentsMcpOAuthUpdateParams.builder()
    .accessToken("xoxp-new-...")
    .expiresAt(OffsetDateTime.parse("2026-05-15T00:00:00Z"))
    .refresh(BetaManagedAgentsMcpOAuthRefreshUpdateParams.builder()
        .refreshToken("xoxe-1-new-...")
        .build())
    .build())
```

That block goes on `CredentialUpdateParams`, which is passed to `client.beta().vaults().credentials().update`. The `mcpServerUrl`, `tokenEndpoint`, `clientId`, `scope` and client secret, all supplied when the credential was created, do not appear again in the example. A rotation job modeled on it handles only what the token renewal changed.